**Briefing: the Metabase plugin in the Claude Marketplace**

Metabase has a listing in the Claude Marketplace, found at claude.com/marketplace/plugins/metabase. Its one-line description reads "Query and explore your Metabase data", and the page carries an "Add to Claude" link.

The listing sums up the plugin's capabilities in three parts. Users can search tables and metrics, they can explore field values, and they can construct or run queries against their data.

Eleven tools come with the plugin, where a tool is a named operation that the plugin provides. In the order the listing gives them, they are:

1. `search`
2. `get_table`
3. `get_table_field_values`
4. `get_metric`
5. `get_metric_field_values`
6. `construct_query`
7. `execute_query`
8. `query`
9. `visualize_query`
10. `create_question`
11. `create_dashboard`

The names follow a few visible patterns. Four begin with `get_`, and they come in two pairs: one pair for tables (`get_table` and `get_table_field_values`) and one for metrics (`get_metric` and `get_metric_field_values`). Four others contain the word "query": `construct_query`, `execute_query`, `query` and `visualize_query`. Two begin with `create_`, namely `create_question` and `create_dashboard`. The remaining tool, `search`, stands alone at the top of the list. One, four, four and two add up to the 11 tools of the Metabase listing.